**Q: How does Claude find out whether my app is on Zapier when it's running the Small Business plugin's build-connector skill?**

The primary route is the Zapier MCP. Anthropic's Small Business plugin declares it in its `.mcp.json` file, so the skill's discovery file expects it to be present in the normal case. Claude is told to call `ToolSearch` for `discover_zapier_actions`, which is Zapier's own app and action discovery tool, and then run that tool with the exact product name. If the app is listed, the next check is whether it has the specific trigger or action the use case needs. A separate fallback using Zapier's public app directory applies only when the Zapier MCP isn't installed or isn't reachable.